Solar installers on a roof ask a Go service about inverter wiring, and its search tool hands Claude entire datasheets. The developer wants those sheets cached for the next requests and has been looking at the code around the runner for a spot to mark them.

The spot is inside the handler, the function that executes the tool. The Go SDK's tool runner (beta) wraps the handler's output in a `tool_result` block, and that outer block's `cache_control` isn't currently settable through the runner. The inner content block accepts it, which is how to request prompt caching for the output.

```go
func(ctx context.Context, input SearchDocumentsInput) (anthropic.BetaToolResultBlockParamContentUnion, error) {
	return anthropic.BetaToolResultBlockParamContentUnion{
		OfText: &anthropic.BetaTextBlockParam{
			Text:         fmt.Sprintf("Found 3 documents matching: %s", input.Query),
			CacheControl: anthropic.NewBetaCacheControlEphemeralParam(),
		},
	}, nil
}
```

`OfText` points to the text block, and `SearchDocumentsInput` is the tool's typed input. In the real service, `Text` holds the datasheet.